**Where responsibility for AI output fits at Anthropic**

Taking full responsibility for what AI produces, and putting AI's role in writing through a diligence statement, are habits Anthropic wants professionals to adopt. Normalizing the practice is meant to help people build intentional relationships with AI use in a variety of settings. Writing such statements and owning the outputs together form a key component of AI Fluency, Anthropic's effort aimed at practical and responsible collaboration between professionals and AI.